**Q: My client marks an MCP server as failed whenever anything shows up on its stderr. That's the right behavior, isn't it?**

A: It isn't. Under the stdio transport of the Model Context Protocol (MCP), specification version 2026-07-28, a server MAY write UTF-8 strings to `stderr` for any logging purpose. That covers informational and debug messages as well as errors, so a perfectly healthy server can produce text there. For this reason the client SHOULD NOT assume that `stderr` output indicates an error condition. What you do with the stream is your choice: the client MAY capture it, forward it somewhere else, or ignore it altogether.